**Diagnosing `not yet supported in a marketplace entry`**

An error like `not yet supported in a marketplace entry` in the `/plugin` **Errors** tab of Claude Code can come from the way hooks were declared for a plugin that lacks `plugin.json`. Without that file, the marketplace entry takes over as the manifest, whatever value `strict` has. A file path or an array is not the form to use for hooks in that entry. The fix is an inline object in the entry's `hooks` field.